**Drafting from one thread with Claude Tag**

Claude Tag can draft a doc, customer reply or ticket from a single Slack thread once that thread has settled its question. The user names the wanted output in the thread where the discussion happened. For a decision record:

```text
@Claude turn this thread into a one-page decision doc: what we decided, the options we rejected, and why.
```

For an outgoing message:

```text
@Claude draft a reply I can send to the customer based on this discussion. Keep it under 150 words.
```